Publishing blog posts and landing pages on a Kajabi site is something Claude can do with dedicated tools: `create_blog_post`, `create_blog` and `create_landing_page`. Further site content has its own tools, namely `add_media`, `create_announcement`, `create_post`, `create_form`, `create_navbar_link` and `create_navbar`. These nine tools are listed for the Kajabi connector in the Claude marketplace.